The Claude Enterprise plan, as described on Anthropic's Claude Code product page, contains everything in the Team plan and five additions. These are Claude Security, usage and ROI (return on investment) analytics, role-based access, spend limits and custom data controls. The Team plan that it builds on is the one that provides Claude Code, Anthropic's coding product, for every seat. Usage limits apply, and plans are subject to change at Anthropic's discretion.